"Can I prove this works on my laptop by Friday, and is that the same setup we ship?" The question comes from a developer at a ski resort who wants Claude to read lift-maintenance records from a tool server that has no public address.

The two halves have different answers. MCP tunnels on Claude Platform, a research preview feature that needs an access request, connect Claude to a private MCP server. For the Friday demo, the MCP tunnels quickstart is the right route: it runs on Docker Compose with manual credential provisioning, in which the developer copies the tunnel's domain and token out of the Claude Console. That combination is the shortest path for local testing.

When the resort moves to production, the developer should switch to one of Anthropic's separate deployment guides: Deploy with Helm or Deploy with Docker Compose.